Duplicate actions in a Zoom Meeting SDK app on Linux are avoided by making callback, promise and event handlers idempotent, so a repeated invocation changes nothing further. The same app should tie each meeting or session state change to the participant's identity and role, and should have explicit handling for reconnects and waiting-room transitions. All three rules make up the event/state handling check of the Meeting SDK Linux preflight runbook in the Zoom plugin, found in Anthropic's knowledge-work-plugins repository.